A template regenerates the encryption key policy for a trivia-night hosting platform on every release. This week's output differs in two ways: it lists only the newest workspace, and someone has added a rule that admits requests from the office network's addresses alone.

Neither change should ship. A key policy for customer-managed encryption keys (CMEK) on Claude Platform on AWS should not use IP-based restrictions, so the address rule comes out.

The shortened list needs repair too. Such a policy can list workspaces by compartment ID, in the `StringEquals` entry for `kms:EncryptionContext:anthropic:compartment_uuid`, or by full workspace ARN, in the `aws:SourceArn` value. Whichever lists the policy has, each must name every workspace that the key is already attached to. The developer changes the template so that a new workspace is appended to the existing entries.